**First week with the Claude API and I hit a 403. Where do I even go to sort that out?**

Open the Console and review your organization's access and its workspace settings. A 403 carries the error type `permission_error`, which means that the request isn't allowed for the credential you used. One cause is that the organization or workspace behind that credential may not perform the operation. Read the error message too: when an access requirement such as a region restriction or identity verification blocked the request, the message says what to do. Resending won't change the result, since a 403 isn't retryable. It also differs from a 401 `authentication_error`, which signals an invalid or missing API key rather than a permissions problem.